**The `details` field of a review item**

`details` holds what is particular to the kind of item that Get Review Item, in the Claude API's beta Compliance API, returns. For a flagged message it has `"type": "message"` and four more fields: `content`, `content_unavailable_reason`, `message_id` and `model`. When `content` is set, it has `"type": "create_message"` and carries the stored `request` and `response`, both without thinking blocks or unpublished fields. `content` is null when `content_unavailable_reason` is set, and the reverse also holds. New types can appear, so accept a type that you don't know.